When the link between a Claude workspace and its Google Cloud Storage bucket is rejected, the developer of a comic script assistant has a quick idea: create a second bucket under a new name and try that one.

Enterprise Frontier Safeguards (EFS, in beta) calls for a different next step. If Anthropic rejects a customer-owned bucket at the moment you put it to use, contact your Anthropic account team before bringing in another bucket. The rule covers both routes:

- **Claude Console:** if Anthropic refuses the bucket when you save the workspace, contact the account team before you connect another bucket.
- **Admin API:** if the attach fails with `error.details.error_code` set to `storage_verification_failed`, do what `error.details.failed_checks` says, and contact the account team before you register another bucket.

A request failing with that code changes nothing unless its `message` lists saved changes.